A Rust developer who wants to call the Claude API with async code, passing typed requests and receiving typed responses, uses the Anthropic Rust SDK. One condition matters when updating the dependency. Moving from one minor release to the next can break existing code for any version before 1.0, because the Rust SDK has beta status.